**`client.beta.memoryStores.memories.create` and `list`**

`client.beta.memoryStores.memories` is the beta resource in the Anthropic TypeScript SDK for the individual memories inside a memory store. `create` sends POST /v1/memory_stores/{memory_store_id}/memories and returns a `BetaManagedAgentsMemory`. `list` sends GET on the same path and returns a `BetaManagedAgentsMemoryListItemsPageCursor`. For both, the first argument is the `memoryStoreID` of the containing store and the second is an object of request parameters, shown as `params` on the SDK client `client`.

```ts
client.beta.memoryStores.memories.create(memoryStoreID, { ...params }); // -> BetaManagedAgentsMemory
client.beta.memoryStores.memories.list(memoryStoreID, { ...params });   // -> BetaManagedAgentsMemoryListItemsPageCursor
```